A useful drift report covers the right things, ranks them, omits noise and rests on real reference data. Naming tokens, components, spacing and interaction patterns gives Claude Cowork a defined checklist. Severity ratings tell triage which items belong in the current sprint. Excluding items that already match removes clutter. Placing the tokens file and component inventory in the working folder means Claude reads them instead of relying on memory. These four choices shape the design system drift review prompt.